A comic-book translation service runs a nightly quality comparison across several Claude models on Amazon Bedrock, and its script puts the same few characters in front of every model name. The developer is adding four models and needs to know which will fit.

Those characters are the prefix of an inference profile ID, which sets where AWS routes the request. Three of the additions take `global`, `us` and `eu`, but not `jp` or `au`:

- Claude Fable 5.2: `anthropic.claude-fable-5-2`
- Claude Mythos 5.2 (limited availability): `anthropic.claude-mythos-5-2`
- Claude Opus 4.5 (deprecated): `anthropic.claude-opus-4-5-20251101-v1:0`

The fourth, the deprecated Claude Opus 4.1 (`anthropic.claude-opus-4-1-20250805-v1:0`), takes only `us`, not even `global`. The one prefix shared by all four is `us`, as in `us.anthropic.claude-opus-4-1-20250805-v1:0`. If the script uses cURL, IDs containing a colon call for version 8.9.0 or later.